One team wants to define a tool in the middle of a conversation, and another wants to compact a long transcript on demand. Both run on Claude Mythos 5.2, where Claude API preserved thinking invalidates reasoning after any rewrite of content already sent. Each need corresponds to a beta that comes up during a preserved-thinking migration. Compaction on demand is covered by `compact-2026-09-04`, while a tool definition placed inside a message calls for `inline-tools-2026-09-15`.